**Migration guide: moving a Go job from single Messages API calls to the Message Batches API**

Teams often begin with one Claude Messages API call per item and later notice that the job could wait for its answers. The Message Batches API (`POST /v1/messages/batches`) runs the same kind of requests asynchronously at 50% of standard prices. With the Go SDK, the move takes four steps.

**1. Audit the request options.** Vision, tools, caching and most other Messages API features carry over. A batch request cannot set `stream`, `speed`, `fallbacks` or `max_tokens: 0`, and it cannot use async tools, which means the wait tool or `status` on a `tool_result`.

**2. Change the parameter type.** Code that built an `anthropic.MessageNewParams` now builds an `anthropic.MessageBatchNewParamsRequestParams`. Most fields match, but the two are separate types.

**3. Give every request an identifier.** Results come back in any order, so position in the input tells you nothing about position in the output. Set `CustomID` to a value that leads back to your own record.

**4. Submit with `client.Messages.Batches.New`.**

```go
batch, err := client.Messages.Batches.New(ctx, anthropic.MessageBatchNewParams{
    Requests: []anthropic.MessageBatchNewParamsRequest{
        {
            CustomID: "review-881",
            Params: anthropic.MessageBatchNewParamsRequestParams{
                Model:     "claude-opus-5-6",
                MaxTokens: 16000,
                Messages: []anthropic.MessageParam{
                    anthropic.NewUserMessage(anthropic.NewTextBlock("Classify this review: arrived late, works well")),
                },
            },
        },
    },
})
if err != nil {
    log.Fatal(err)
}
fmt.Println(batch.ID, batch.ProcessingStatus)
```

The call returns a batch and an error, not the model's reply. Keep `batch.ID`, because later status checks and result retrieval need it.